When a briefing rests on limited data or emerging information, it gets the label LOW CONFIDENCE. Good sources with some gaps earn MEDIUM CONFIDENCE, while multiple reliable sources and verified data earn HIGH CONFIDENCE. Stating one of these levels is something Claude is told to do always, under the confidence indicators of the executive-briefing skill in Anthropic's GitHub repository anthropics/claude-agent-sdk-demos.